**`EnterWorktree` and Claude-managed worktrees**

`EnterWorktree` in Claude Code gained the ability to switch between Claude-managed git worktrees in the middle of a session with version 2.1.157, released May 29, 2026. A second worktree change arrived alongside it: worktrees managed by Claude were left unlocked once the agent finished. That allowed the git commands `git worktree remove` and `git worktree prune` to clean them up.

```bash
git worktree prune
```